**Q: What's the Financial Analysis part of an initiating-coverage report supposed to do?**

It analyzes the company's historical performance using data from the financial model. Under Task 5 (Report Assembly) of the initiating-coverage skill, in the equity-research plugin of Anthropic's anthropics/financial-services repository, Claude is instructed to discuss trends in revenue, margins and cash flow, to reference specific charts and tables, and to "Lead with numbers". Financial Analysis runs 1,200-1,800 words. It is the first of the five quantitative sections, the ones that interpret the financial model, that Claude is told to write in Step 3.